While tidying a desktop chat client, Amara notices that it still announces an optional Model Context Protocol (MCP) add-on that the newest protocol revision has absorbed. She is about to delete the announcement as dead code, although some of the servers her client talks to run older revisions.

She should leave it in. The add-on is an MCP extension, an optional capability beyond the core protocol. When a Standards Track SEP (a formal specification proposal) promotes an extension into the core specification in protocol revision R, the feature counts as core behavior only for requests that declare R or later. For revisions earlier than R, the extension's final revision still applies. A client that supports those earlier revisions should keep advertising the extension in the `extensions` field of its capabilities. Amara's client still supports the earlier revisions, so its entry stays where it is.